**Why can Claude still write to a repo I took out of a Claude Tag Bundle?**

*I even cleared the list through the API. I figured that cuts access for good.*

Removing an entry or clearing a list in the Claude Tag API (beta, Claude Enterprise only) doesn't guarantee that. A session can have several Bundles, and write access from any one of them is enough to let it write. A read-only grant in another Bundle doesn't override that. Bundles that Claude Tag manages count too, such as a channel's own Bundle, so check those as well.

Running sessions are a separate matter. Whatever a session already copied from the repository stays with that session after the removal.